The consequential-action gate in `/ip-legal:portfolio --update`, from the ip-legal plugin of Anthropic's claude-for-legal repository, asks a non-lawyer whether a maintenance filing or fee payment has been confirmed. If it hasn't, the gate says not to record it as filed yet and lists what to bring to the attorney:

- the asset ID
- the jurisdiction
- the deadline type
- what the IP management system shows
- what the user believes was filed and when
- where that belief came from